**Q: Could I keep a single reminder message and move it to the bottom of the history on each request? Duplicates feel wasteful. (Claude Fable 5.1, beta `clear_at`.)**

Don't move it. Moving the reminder means deleting it from its old position, and removing or rewording an earlier copy counts as editing earlier turns. On Claude Fable 5.1, that invalidates the thinking blocks that came after the copy you touched.

The correct pattern for a turn-scoped system message (a `role: "system"` entry with `clear_at: "next_user_message"`, beta header `mid-conversation-system-clear-at-2026-08-21`) is to add a new copy each turn and leave every older copy where it sits, unmodified. This applies to the tool-call batching nudge too. The duplicates aren't wasteful: once a later user message exists, the Claude API clears the old copies, the model no longer sees them, and they cost no input tokens.